**Code Review: Opus IDs in a Python Model Map**

A pull request adds a Python dictionary that translates the names users type into Claude API model IDs:

```python
OPUS_IDS = {
    "opus": "claude-opus-5",
    "opus 5.5": "claude-opus-5-5",
    "opus 4.8": "claude-opus-4-8",
    "opus 4.5": "claude-opus-4-5",
    "opus 4.1": "claude-opus-4-1-20250805",
    "opus 4": "claude-opus-4-20250514",
}
```

**The "opus" entry is wrong.** With no version attached, "opus" should map to `claude-opus-5-6`, Claude Opus 5.6. The value `claude-opus-5` belongs to the phrase "opus 5". Please add separate keys for "opus 5" and "opus 5.6", the latter also pointing to `claude-opus-5-6`.

**The 5.5 and 4.8 entries are correct.** Claude Opus 5.5 is `claude-opus-5-5` and Claude Opus 4.8 is `claude-opus-4-8`. Two versions are missing: Opus 4.7 is `claude-opus-4-7`, and Opus 4.6 is `claude-opus-4-6`.

**The 4.5 entry needs a warning.** The ID is right, but Claude Opus 4.5 is deprecated and retires from the Claude API on 2027-01-22. Return the ID together with a message that suggests `claude-opus-5-6`.

**The last two entries should go.** Claude Opus 4.1 and Claude Opus 4, which users also call Opus 4.0, are retired and no longer available on the Claude API. Handle "opus 4.1", "opus 4" and "opus 4.0" by telling the user that the model is retired and offering `claude-opus-5-6` as the replacement.